# How to stop or limit PR Steward

PR Steward (public beta, Team and Enterprise plans) is an agent that pushes fixes to GitHub pull requests for failing checks, merge conflicts and review feedback. It commits and replies to comments without asking first for as long as it watches a pull request. The controls below work at three scopes.

## One pull request

Look for the `claude-pr-steward-watching` label, which a pull request has while PR Steward watches it. Then do either of the following:

- Remove the `claude-pr-steward-watching` label.
- Post this comment on the pull request:

```
@claude stop
```

## Pull requests that you open later

1. Sign in to claude.ai.
2. Go to **Settings > Code**.
3. Find **PR Steward**, or open https://claude.ai/settings/claude-code#pr-steward directly.
4. Turn off or limit PR Steward there.

## A whole repository

Changing the repository's setting is a job for an Owner or a Claude Ship admin. They can set the repository so that PR Steward normally starts only when someone asks it to. They can also widen its reach so that it includes drafts.

Some pull requests need no action, because PR Steward skips them: drafts (unless the repository's setting includes them), pull requests from forks, and pull requests opened by someone without write access to the repository.

## A related error

Auto-fix is a separate feature that works on failing checks and review comments in your own sessions. If you ask to auto-fix a pull request while PR Steward is watching it, the request fails, so check for the watching label when you see that failure.